The AWS STS `GetWebIdentityToken` API is the recommended way for an AWS workload to authenticate to the Claude API through Workload Identity Federation (WIF). STS is the AWS Security Token Service. The workload calls this API, receives an OIDC identity token signed by AWS, and exchanges that token for access to the Claude API. The call works anywhere the workload holds AWS credentials, which covers Lambda, EC2, ECS, and EKS.